# Paying in Tokens to Wait Less: Four Trades in Claude API Agents

Each call in a multi-turn agent on the Claude API waits for its own first token, so shortening a task often means making fewer calls or overlapping them. Several techniques for doing so change how much the model reads, and each carries its own price.

**Prefetching.** Some tasks open with tool calls that the application can foresee. The application can run those tools before the first request and place their results in the first user turn. The round trips disappear, but the results add input tokens to every call that remains.

**Richer tool responses.** A tool that serves bigger pages, or accepts a list of IDs rather than one, lets a heavy task complete in fewer calls. Input tokens rise and the context fills sooner, and both effects must be weighed against the calls saved.

**Packing.** In a job whose finish time matters, several items can share one request when the task allows it. The price here is a risk to accuracy: the model is reading something different from a single-item prompt, so an eval (a fixed set of test tasks with scored results) should confirm quality item by item.

**Subagents.** A subagent is a separate request with a context of its own that handles one independent subtask. Running several at once saves time but can cost more, since each one reads its own context, and requests sent at the same moment do not share a prompt cache. Apply any cost limit to the main agent and its subagents as one total.

The size of each gain depends on the model, workload, traffic and network, so it has to be measured.